The back end of a garden-design chatbot logs "request failed" whenever it starts a customer's billing approval, yet the response body looks healthy. The code treats any status other than 200 as an error.

In Claude Platform OAuth (beta; behavior can change), the pushed authorization request (PAR) endpoint, `https://auth.claude.com/v1/oauth/par`, signals success with HTTP 201. Its response contains `request_uri` and `expires_in`. The developer changes the check to 201.

The next step is to send the person's browser to the authorization endpoint, which is the approval page, with only two parameters: the app's `client_id` and the `request_uri` value that PAR returned.

```
https://auth.claude.com/oauth/authorize?client_id=<client ID>&request_uri=<value from PAR>
```

Values such as `scope`, `state`, and `redirect_uri` already went to the PAR endpoint and stay out of this URL.